A wildlife rehabilitation center owes a foundation its end-of-grant report. In past years Bram, the center's administrator, spent days flipping between the award letter, a program spreadsheet and the expense records.

The `/grant-reporting` skill in Claude for Nonprofits, used in Claude Cowork, drafts this kind of report. Claude sets the center's outcomes against each goal in the award letter and its spending against each budget line. Each figure is taken from the center's documents with the source cited, and Claude shows its work for any figure it calculated. Bram provides the funder's report form or template, the award letter or grant agreement, the outcomes for the reporting period, and spending by budget line. Before submitting, he makes sure the figures in the draft match the center's program and financial records.